Checking retrieval performance by itself, apart from the end-to-end system, takes a single Promptfoo command in Anthropic's claude-cookbooks Retrieval Augmented Generation (RAG) cookbook. It is issued through npx from the cookbook's `evaluation` directory:

```
npx promptfoo@latest eval -c promptfooconfig_retrieval.yaml --output ../data/retrieval_results.json
```

The run saves its results in `../data/retrieval_results.json` and takes its settings from the config file `promptfooconfig_retrieval.yaml`.